**I've recruited for years, and I read "Sourced" as a name on a list that nobody has contacted yet. Does Anthropic's HR plugin use it the same way?**

No. In the `recruiting-pipeline` skill of Anthropic's HR plugin (anthropics/knowledge-work-plugins), Sourced is described as "Identified and reached out", so a candidate at that first stage has been both found and contacted. The key action listed for Sourced is personalized outreach. The second stage, Screen, is a phone or video screen, and its key action is to evaluate basic fit. Under the skill's definitions, outreach therefore belongs to Sourced, while the check of basic fit belongs to Screen.